**Decision guide: which headers does a mid-conversation tool change need on the Claude API?**

The Claude API has a beta capability that places a tool's full definition in a system message sent partway through a conversation. Two questions settle whether it fits a task and which headers go with it.

**Question 1: Is the change one that the feature covers?**

It covers a developer who, in the middle of a conversation, wants to bring in a new tool, alter the schema of a tool, or upgrade a server tool to a newer version. In each of these cases the prompt cache is not invalidated by the change.

**Question 2: Is the definition an MCP toolset?**

The answer determines whether one header is enough or a second is needed.

| What the mid-conversation system message carries | Headers |
|---|---|
| A tool's full definition | `inline-tools-2026-09-15` |
| A definition that is an MCP toolset | `inline-tools-2026-09-15` and `mcp-client-2026-09-15` |

The first header, `inline-tools-2026-09-15`, is the one that the beta is used with, so it appears in both rows. The second, `mcp-client-2026-09-15`, belongs to the MCP connector. It is sent in addition to the first header, not as a replacement for it, and with both present the definition can be an MCP toolset.

**Where the definition goes.** In either row, the definition is carried by a `tool_addition` block in the mid-conversation system message.

**Condition to remember.** The capability is in beta on the Claude API.